Before each release, the lead developer of a board game café's reservation bot updates a table with one line per outside dependency, noting its maturity and any labels the vendor attaches. The newest line covers the part where Claude reasons, asks for a lookup and then answers. On Claude Platform that is the Messages API tool loop with thinking: Claude returns a `thinking` block and a `tool_use` call, and the bot's code sends the result back in a second request.

Its status is stable, so the maturity cell can say exactly that. It is also listed as ZDR eligible, and that label comes with a condition that belongs in the table: restrictions apply to Covered Models. Writing only "eligible" would drop the caveat. The accurate entry reads "stable; ZDR eligible, with restrictions for Covered Models."